A media group's central platform team hears that an editor at one of its magazines built a handy headline add-on for Claude, and a developer wants to inspect the files. Each magazine has its own Claude Enterprise organization under the group's parent organization, and the add-on sits in the editor's personal marketplace.

With the Plugins API, a key bound to the parent and scoped `read:org_audit` or `read:compliance_org_data` (the latter while the Compliance API is on) can download members' personal plugin files across organizations. The developer names the magazine's organization in the query string:

```text
GET /v1/organizations/plugins/{plugin_id}/versions/{version}/content?organization_id=<organization UUID>
```

The target must be under that parent and have access to the API, which rules out Claude Console organizations and those with HIPAA readiness enabled. The Compliance API Activity Feed may log such a download, though a record is not guaranteed.